Reviewers on a software team skim past the comments that their pull request bot leaves, because Claude Opus 4.8 explains background that everyone already knows. The maintainer's system prompt has grown into a list of prohibitions: no lectures, no restating the diff, no long samples.

A direct request for concision is a good base for lowering verbosity on Claude Opus 4.8:

```text
Provide concise, focused responses. Skip non-essential context, and keep examples minimal.
```

Specific kinds of verbosity, such as the over-explaining seen here, can be addressed with additional instructions. The form of those additions matters. Positive examples that show the appropriate level of concision tend to be more effective than negative examples or instructions about what not to do. The maintainer would do better to paste in two or three short review comments that the team liked than to extend the list of prohibitions.